Anthropic's webinar "Claude for Nonprofits: Moving Your Workflow Beyond Chat" describes chat as "the fastest way to get something useful out of Claude" and also as the place where most nonprofit teams stop. It names three consequences of stopping there. Every conversation starts from zero. The output depends on whoever is writing the prompt. The techniques that a team's best people figure out never reach the rest of the team.